**Q: We use `apiKeyHelper` with Claude Code. How do I control how often the credentials get refreshed?**

Set the environment variable `CLAUDE_CODE_API_KEY_HELPER_TTL_MS`. It defines the interval at which credentials should be refreshed when you use the `apiKeyHelper` setting, and the value is in milliseconds, so five minutes is `300000`. Placing it under the `env` key of `~/.claude/settings.json` applies it every time `claude` runs:

```json
{
  "env": {
    "CLAUDE_CODE_API_KEY_HELPER_TTL_MS": "300000"
  }
}
```

For a single terminal session on macOS, Linux, or WSL, run `export CLAUDE_CODE_API_KEY_HELPER_TTL_MS="300000"` before launching `claude`.